An engineering manager's team is building a feature close to what a prospective partner is about to demonstrate under a confidentiality agreement. He worries that the partner could later say the idea was taken from them. The protection he needs is an independent development carveout, an exception for work done on one's own.

The `/triage-nda` skill, in the Legal plugin of Anthropic's knowledge-work-plugins repository, takes the standard position that a non-disclosure agreement must include a carveout for information independently developed without reference to or use of the disclosing party's confidential information. The skill warns that leaving it out could create claims that internally developed products or features were derived from the counterparty's confidential information. Where the clause is missing, its redline approach is to add the standard independent development carveout. Qualified legal professionals should review the analysis before anyone relies on it.